Before writing an ingestion worker for an online tutoring service, a developer wants to test one thing from the terminal: fetch only the Claude organization events that came after the batch pulled yesterday.

The Compliance API Activity Feed handles this with a single GET request. The `before_id` parameter takes the `first_id` value from a previous response and returns activities newer than that point:

```bash
# before_id is the first_id from a previous response
curl --fail-with-body -sS -G \
  "https://api.anthropic.com/v1/compliance/activities" \
  -H "x-api-key: $ANTHROPIC_COMPLIANCE_ACCESS_KEY" \
  -H "anthropic-version: 2026-10-21" \
  --data-urlencode "limit=5000" \
  --data-urlencode "before_id=activity_01DeFgHjKmNpQrStUvWxYzAb"
```

The key in `x-api-key` is a Compliance Access Key or Admin API key holding the `read:compliance_activities` scope. A `limit` of 5,000 is the largest page size allowed. The `before_id` value is an opaque cursor, so the developer copies it exactly as received and never parses it.